A 400 can arrive in the middle of a conversation even though the application never touched its stored messages. If the conversation uses a remote MCP server through the Claude API's beta MCP connector, check whether that server's tools changed between turns. Claude Fable 5.2, Claude Mythos 5.2, Claude Opus 5.6 and Claude Sonnet 5.6 treat such a change as a history edit, which can fail the next request. The preventive measure for multi-turn code is to pin the tool list.